Every Monday, a developer at a language-learning app company confirms that single sign-on is still set up as recommended for the team's Claude organization, then ticks a box in a tracker. She would like the verdict to come from a machine.

Security posture in claude.ai already produces it. Single sign-on is covered by `sso_enabled`, an automatic control. For this kind of control, an automatic check compares the current value (`current_value`) with the recommended value (`desired_state`), and the check decides the result. Her tracker can read that result through the Compliance API.

One exception matters. The check decides unless an attestation is in effect, meaning a person's recorded statement of how the organization stands on the control. A passing result can therefore come from an attestation, such as an accepted risk, instead of from the check.